**Seeing a Grant Portfolio at Once in Claude.ai**

A researcher choosing among many funders is weighing four things: the odds of winning, the size of the award, the deadline, and the effort an application takes. A spreadsheet can be ordered by only one of them at a time, and whichever sort is applied brings one dimension forward while hiding the others. The Claude Academy use case "Work through grant options in chat" addresses decisions of this kind by having Claude plot every funder in a single view in Claude.ai. The researcher then filters, tests scenarios, requests a prioritization and narrows the field together with Claude.

The chart arrives inside the conversation as part of Claude's answer. For grants it can take the form of a risk-reward scatter, a plot that sets the chance of success against the payoff. Filters narrow the chart and its table together, and buttons convert the picture into a ranked shortlist.

Four spreadsheet columns fit on one chart because Claude encodes them as position, size and color. Long shots gather in the upper-left corner and safe bets gather in the lower-right. The researcher's strategy sits in the distance between those two corners.

At the top is the expected-value card, the one number that takes realism into account. It is best read against the raw total of the list. The gap between the two figures tells the researcher how much of the list amounts to lottery tickets.